**We haven't rolled out Claude Science yet, so I assume nobody in our Enterprise org can point Claude at a server over SSH. Correct?**

That assumption is wrong for most organizations. On Team and Enterprise plans, SSH is on by default whether or not you've set up Claude Science. HIPAA organizations are the exception.

It matters if your organization uses **Chat and Cowork unified** or Cowork in the cloud. In that case, a member who adds an SSH connection in the **Code** tab of the Claude desktop app can let Claude use that machine in chats and tasks. Over SSH, Claude runs shell commands as that member with no sandbox, so it can change and delete files on the machine.